**One nudge for a turn that ran out of tokens mid-thought**

"You ran out of output tokens. State your final answer concisely now." The Claude Cookbook's hand-written Python zoom-tool loop sends this user message after appending Claude's partial assistant turn to `messages`. It applies when a Messages API response ended with `stop_reason == "max_tokens"` and has some content, none of it a text block or a tool call. The request is made at most once per run of the function. A boolean set to `False` before the loop and flipped at the first use enforces that limit, and it is called `nudged`.

```python
nudged = False   # before the loop
nudged = True    # when the wrap-up message is sent
```